An engineering manager plans to have his team explore design alternatives on parts that have been in production for years. He assumes that the files are sound because the parts ship, and he asks what is most likely to go wrong.

Anthropic's Claude for Manufacturing plugin gives a direct answer in its design-space-explore skill: "Many real production models are not properly parametric." A properly parametric CAD model is built from dimensions that other geometry depends on, so changing one regenerates the dependent features. A model can look that way in its tree while a sketch constraint or a hard-coded value actually fixes the geometry.

The skill does not treat this as an edge case to handle gracefully. It calls it the single biggest practical risk in the skill, and it runs a parametric check on each requested parameter before any variants are generated.